**`ExtractedGraph`, `Entity` and `Relation`**

`ExtractedGraph` is the Pydantic schema that the Claude Cookbook guide "Knowledge graph construction with Claude" passes to the Anthropic Python SDK for extraction. It holds a list of `Entity` objects (name, type, description) and a list of `Relation` objects (source, predicate, target). A `Literal` limits entity types to five values.

```python
from typing import Literal
from pydantic import BaseModel

EntityType = Literal["PERSON", "ORGANIZATION", "LOCATION", "EVENT", "ARTIFACT"]

class Entity(BaseModel):
    name: str
    type: EntityType
    description: str

class Relation(BaseModel):
    source: str
    predicate: str
    target: str

class ExtractedGraph(BaseModel):
    entities: list[Entity]
    relations: list[Relation]
```